`deletion_protection` is a boolean argument of `anthropic_beta_tunnel`, the Anthropic Terraform provider's MCP tunnel resource, and it defaults to `true`. While it is on, Terraform refuses to destroy or replace the tunnel, an action that would archive it. To destroy or replace the tunnel on purpose, set the argument to `false` and apply that change first:

```terraform
resource "anthropic_beta_tunnel" "example_beta_tunnel" {
  display_name        = "Internal MCP servers"
  deletion_protection = false
}
```